**TRES Finance plugin for Claude Code**

The TRES Finance plugin is the official plugin from TRES Finance (tres.finance) for Claude Code. It covers three areas of work: blockchain accounting workflows, ledger management and transaction analysis. Its files sit in the `tres-finance-plugin` directory of the GitHub repository anthropics/claude-plugins-community, where a `.claude-plugin` folder holds `plugin.json` and `marketplace.json` and a `skills` folder holds one subfolder per skill.